**Q: What exactly gets fingerprinted when I pass `--approve-harness` to the claude-api skill's eval runner scaffold?**

Running `runner-scaffold.mjs` with `--approve-harness` records a sha (a hash) over three things. The first is the runner file itself. The second is any lockfile sitting beside the runner or in the directory you run it from. The third is `_state.json.harness_paths`, the `harness_paths` list in `_state.json`. The recorded sha feeds the scaffold's harness-integrity gate, which detects changes in the digested files. Coverage stops there: `node_modules/` is outside it, as are other files you haven't listed in `harness_paths`. The flag is for the human user to pass, never the coding agent.